`descendants` and `ancestors` are two Confluence Cloud v2 endpoints for walking the page tree, both listed in the confluence-api skill of Anthropic's claude-tag-plugins repository. `GET /api/v2/pages/{id}/descendants` returns descendants and takes a `depth` from 1 to 10, with a default of 2. `GET /api/v2/pages/{id}/ancestors` returns the chain from the root down to the parent and leaves out the page itself. A related call, `GET /api/v2/spaces/{spaceId}/pages`, lists a space's pages, and its `depth` is `all` or `root`.